**Claude for Teachers and Claude for Education: A Comparison**

Anthropic has two similarly named offerings for educational institutions, and they serve different levels of schooling. Claude for Teachers is for U.S. K-12 schools and districts. Claude for Education is a version of Claude tailored for higher education institutions.

| | Claude for Teachers | Claude for Education |
|---|---|---|
| Audience | U.S. K-12 schools and districts | Higher education institutions |
| Form | A free Enterprise offering | A version of Claude tailored for higher education |
| Named features | Teaching skills grounded in learning science; a direct connection to academic standards in all 50 states | Learning mode and new programs for students, both part of the launch |

The free terms of Claude for Teachers carry two limits. They apply to qualifying organizations, and they run through July 30, 2028. Anthropic counts the teaching skills and the standards connection among the premium Claude capabilities that the offering includes.

Claude for Education launched with campus-wide access at three institutions: Northeastern University, the London School of Economics and Political Science, and Champlain College. That list describes the launch, which also brought Learning mode and the new student programs.

The level of schooling is the simplest way to keep the two names apart. A school district in the United States falls within the audience for Claude for Teachers, while a university or college such as Champlain College falls within the audience for Claude for Education.